**From Ticket to Pull Request: The Course of a Virtual Claude Code Workshop Session**

Anthropic sets one goal for attendees of its Virtual Claude Code Workshop, presented with Tenex: take a ticket to a pull request (PR) in 90 minutes. The work is hands-on from the first minute.

*The starting point.* Attendees face a fintech merchant console they have not seen before, together with a real ticket. This is a real codebase and not a to-do app. The session runs as one continuous workday with Claude Code instead of a tour of features, and the change is planned before any code is written.

*The four hands-on steps.*

1. Clone the repository.
2. Trace the code.
3. Build the feature.
4. Open the PR.

*Help along the way.* Engineers from both Anthropic and Tenex are on the call to unblock attendees.

*The end point.* Each attendee walks out with two pieces of tooling: a CLAUDE.md file and a skill that the attendee wrote. They are checked into git. Anthropic's description says they are "ready to drop into your own repo Monday morning" and sums up the outcome as "Leave with tooling, not a pile of notes."